# Runbook: move a Python batch job off its long-term Bedrock token

A nightly Python script calls Claude in Amazon Bedrock with a long-term bearer token (AWS's name for it is an Amazon Bedrock API key). The administrator plans to block such tokens. Change the job first, then apply the block.

**1. Check how the job authenticates.** The script uses the Anthropic Python SDK and passes only a region:

```python
from anthropic import AnthropicBedrockMantle

client = AnthropicBedrockMantle(aws_region="us-east-1")

message = client.messages.create(
    model="anthropic.claude-opus-5-5",
    max_tokens=1024,
    messages=[{"role": "user", "content": "Hello, Claude"}],
)
```

With no credentials given at creation, the client prefers `AWS_BEARER_TOKEN_BEDROCK` to its AWS credential chain.

**2. Switch credentials.** Provide `AWS_ACCESS_KEY_ID`, `AWS_SECRET_ACCESS_KEY`, and `AWS_SESSION_TOKEN`, which are part of that chain. Then remove `AWS_BEARER_TOKEN_BEDROCK` from the job's environment. While it remains set, it wins over those three variables and the job keeps sending the old token.

**3. Write the policy.** Long-term tokens work on `bedrock-mantle` and on `bedrock-runtime`, so each endpoint gets its own Deny statement:

- Deny `bedrock-mantle:CallWithBearerToken` when `bedrock-mantle:bearerTokenType` is `LONG_TERM`.
- Deny `bedrock:CallWithBearerToken` when `bedrock:bearerTokenType` is `LONG_TERM`.

Express each condition with `StringEquals`, and give each statement a `Resource` of `*`.

**4. Note what remains open.** These statements deny calls made with a long-term token. They do not prevent anyone from generating one. Generation is governed by separate policies, which the Amazon Bedrock User Guide covers under "Control permissions for generating and using Amazon Bedrock API keys."